Every five minutes, an uptime monitor at a hotel concierge chatbot company sends a tiny "are you there" prompt through each Claude Platform workspace, and it picks up new ones automatically. A hotel group that brings its own key along with its own bucket is now being set up.

That monitor has to skip the hotel group's workspace for now. The workspace is a linked workspace, which means it is tied to one customer's user profile. With Enterprise Frontier Safeguards (EFS), if the customer uses a key, no request should be sent through the linked workspace until the key is attached. Test requests are not exempt, so a health check counts the same as guest traffic.

The developer excludes this workspace from monitoring, attaches the key through the Admin API, and only then adds the workspace back and lets the chatbot's requests through.